**Having Claude look for tools in ordinary words**

Some developers prefer that Claude search a tool catalog with everyday phrasing and no regex syntax. The Claude API supports this on Claude 4.5 and later models: Claude writes a natural language query of no more than 500 characters, and the API returns the matching tools. The feature that behaves this way is the BM25 variant of the tool search tool, added to the `tools` array with the type `tool_search_tool_bm25_20251119` and the name `tool_search_tool_bm25`.